**Customer doubled their cap for our app and we're still blocked**

*Their admin raised it this morning in the Claude Console. Our linked billing requests keep failing with 429 `enforced_spend_limit_reached`. Is there a delay?*

No delay is involved, because the customer's cap was never the cause. This 429 from the Claude API means that your own organization reached the monthly spend cap of its usage tier. Nothing on the customer's side can lift it.

Two things clear it: requesting a higher monthly spend cap for your organization, or waiting until the next month begins in UTC. Resending before then fails, even as a request that you pay for.

The customer's spend cap for your app shows up in the linked billing beta under a different error, 402 `linked_organization_spend_limit_reached`.